**Slint AI Plugins: a briefing**

Slint AI Plugins is a plugin listed in the Claude marketplace. Its listing says the plugin "Enhances Claude's ability to work with, debug, and build Slint GUI applications." GUI stands for graphical user interface, so the stated scope is Slint applications with a visual interface, and the listing names three activities: working with those applications, debugging them, and building them. This description is the listing's own claim about the plugin.

The marketplace shows the plugin's developer tier as Verified. A verified plugin is one that comes from a developer whose identity Anthropic has verified, so the label concerns who the developer is. The plugin is filed under two categories, Engineering and Code.

Two components are included. The first is Slint Docs, which connects to docs.slint.dev. The second is written in lowercase as `slint`. It is intended for use when writing, editing, debugging, or reviewing `.slint` UI code, where UI means user interface. It is also meant for wiring that code to Rust, C++, JS or Python.

In short, a person browsing Engineering or Code plugins in the Claude marketplace will find Slint AI Plugins marked Verified, described as help for Claude with Slint GUI applications, and made up of Slint Docs and `slint`.